A front-end developer at an events company designed his own meeting screen for the company's Mac app in place of the stock one. After the team updated its meeting library, parts of that screen stopped working, and he cannot tell whether his own code is at fault.

The library is the Zoom Meeting SDK on macOS, and the troubleshooting guide in the Zoom plugin for Claude treats this as a custom UI regression. It recommends verifying that the default UI still works. The purpose is to isolate issues in the custom layer: a working default UI points toward his own screen.

The guide also recommends re-checking rendering and feature-controller dependencies after SDK upgrades. Since his trouble followed an upgrade, he runs the meeting in the default UI first, then reviews the rendering and feature-controller dependencies of his custom screen.